An error from the Claude API after pointing a request at Claude Opus 5.5, Fable 5.1 or Fable 5.2 can come from the thinking configuration. These models think before responding at all effort levels, with no way to switch that off. They reject requests that turn thinking to `disabled`, and they reject requests that specify a manual thinking budget through `budget_tokens`. The supported approach for these three models is adaptive thinking combined with a chosen effort level.